A data analyst named Oyelaran tries to install an add-on for Claude Code, and the attempt fails. He retypes the install line three times, checking the add-on's spelling, although the error text talks about a catalog that can't be found.

Claude Code installs plugins from marketplaces, which are catalogs of plugins. An error message comes from the stage that produced it, and that stage isn't always the command that was run. A plugin install can fail because a marketplace is missing, so the exact wording of the message is a better guide than the command he typed. Here the problem lies in adding the marketplace. In a session, he adds it and then repeats the install:

```text
/plugin marketplace add <source>
/plugin install <plugin>@<marketplace>
```